A platform engineer at a publishing house is planning launch day for an admin portal. It will show activity records and usage reports for the company's Claude Enterprise organization. Her checklist has a single line for credentials, "create the key", scheduled last.

Two steps belong ahead of that line. The portal needs an Enterprise Admin API key, which reaches what its scopes (permissions) allow, and some scopes have prerequisites. If the key will carry Compliance API scopes, which her activity view depends on, the Compliance API must be enabled first. If it will carry `read:analytics`, the organization must first get access to the Claude Enterprise Analytics API.

Her revised order is to enable the Compliance API, get access to the Claude Enterprise Analytics API, and then have the key created in claude.ai. A key that includes `read:analytics` needs the primary owner, because organization owners can select only Compliance API scopes.